**`EQUIVALENCE.json` shows no differences, but also zero cases executed. Pass or fail?**

Fail. In Anthropic's Code Modernization plugin, which aims to prove that new code behaves like the old, `EQUIVALENCE.json` is the equivalence stage's artifact. It records the cases executed, how many came out the same and how many differ. The `modernize-status` command counts three conditions as failure: any differing case, any missing case, or zero cases executed. An empty run therefore does not pass just because nothing differed, and a single differing or missing case is enough to fail a run in which all the other cases matched.